**New to this: someone on my team wrote "use RFC 8785" in a ticket about verifying Access Transparency events. What is it, and where does it come in?**

RFC 8785 is the JSON Canonicalization Scheme, published at https://www.rfc-editor.org/rfc/rfc8785. The Access Transparency transparency log (beta) uses it for its leaves. A leaf is the entry that each new Access Transparency event (`anthropic_access` or `cmek_preserve`) becomes in the log's Merkle tree.

It matters when you write a verifier. The verifier rebuilds the leaf entry for an event and checks it against an inclusion proof, which must reproduce the signed root hash. Canonicalization is only part of the leaf format: the first byte of a leaf entry is the leaf version, which says which set of fields the leaf commits to. The tree and proof algorithms come from a different document, RFC 9162.